A developer at a commercial bakery supplier nearly abandons a request. Staff use a Claude-based purchasing assistant, but restaurants also use an ordering tool that the company built on Claude, and she has read that Anthropic's safeguards program is for in-house work.

Enterprise Frontier Safeguards (EFS), a beta program, is indeed for an organization's internal use only, unless Anthropic approves the company to offer EFS to its customers. Having outside users doesn't bar an application, though. She can still apply in the Verification Portal, and the application covers internal use such as the purchasing assistant. For the ordering tool, the answer depends on whether it is a promptable offering, one where outside people prompt the model and get open-ended responses. A promptable offering isn't covered by the application; any other product is.